When measuring a harness that moves one Claude conversation between models, routing losses and history edits are reported separately, so a fallback turn does not inflate the number of prefix breaks. A changed `model` field between two requests is also not treated as a MISMATCH. In the preserved-thinking migration tooling, the probe shows the routing loss per turn as `model_drops=N` and per conversation as `model_drop_turns`, while `prefix_diff.py` marks the request pair containing the change with `model_switch=A->B`.